The `delete:compliance_user_data` scope applies to four kinds of content in Claude's Compliance API: user chats, files, projects, and code artifacts. A Compliance Access Key that holds it can delete them permanently. If the same workflow also reads data, create two Compliance Access Keys, one with the read scopes and one with the delete scope. With that split, a read key that leaks cannot be used to delete anything.